Each morning, an analyst at a freight broker asks IT to swap a fresh token into her pricing connector's settings by hand. The administrator already has a small program that can fetch the token on the laptop.

Claude Desktop on 3P can run that program itself. In the connector's `managedMcpServers` entry (one MCP server in the managed configuration), `headersHelper` is the absolute path to an executable that prints a JSON object of HTTP headers on stdout:

```json
"headers": { "X-Region": "eu" },
"headersHelper": "/usr/local/bin/pricing-headers"
```

The program prints something like:

```json
{ "Authorization": "Bearer <token>" }
```

Its output is merged over the static `headers`, so both headers are sent. On conflict the helper wins: if it printed `X-Region` too, its value would replace `eu`. A `headersHelper` value delivered by a bootstrap server applies only after the user approves it by default, unless machine-scoped device management set that server's address.